**What's the TypeScript option for the number of tool calls `EnvironmentWorker` runs at the same time? About to turn on async tools.**

It's `maxConcurrentCalls` in TypeScript. The same option is `MaxConcurrentCalls` in Go, and its base name is `max_concurrent_calls`. Both `EnvironmentWorker` and the session tool runner, which can serve tool calls for Claude Managed Agents (beta) sessions, have this option for how many calls run at the same time.

Check your installed version first. If either one serves your calls, update to the latest version before you use async tools, the setting that lets the agent keep working while its tool calls run. You turn async tools on at session creation and can't change the setting afterward.